**Q: The default way to score competitor features in the competitive-brief skill is four word labels, not numbers. Right?**

Right. For feature comparisons, the competitive-brief skill in Anthropic's product-management plugin recommends its simple rating scale for most cases, and that scale has four levels:

- **Strong**: a market-leading capability with deep functionality, well-executed.
- **Adequate**: a functional capability that gets the job done but is not differentiated.
- **Weak**: the capability exists but is limited, with significant gaps or poor execution.
- **Absent**: the product does not have the capability.

A product with a poorly executed version of a feature is therefore rated Weak, while a product without the feature is rated Absent. The skill keeps its numeric 0 to 5 scale for deep-dive comparisons.